A systems administrator at a small architecture studio has two proxy addresses in his notes. One is a SOCKS tunnel he set up years ago. The other is an HTTP proxy whose address he always pastes with a username and password in front of the host. He wants Claude's desktop app to use one of them.

Neither will work as written. In Claude Desktop on 3P, the third-party deployment, the managed-configuration key `egressProxyUrl` (Proxy server URL, since version 1.44121.1) sends the app's and the agent's traffic through an HTTP proxy. It rejects SOCKS proxies, which rules out the tunnel. It also rejects URLs with embedded credentials, the `user:pass@` part, which rules out his usual way of writing the second address.

The value he enters must name an HTTP proxy and carry no `user:pass@` portion.